A teacher has received generated charts before in which the axis labels ran into each other and two lines were nearly the same shade. He wants to know whether anyone checks the picture itself rather than only whether the code ran. The graphing skill in the claude-tag-data-viz plugin (anthropics/claude-tag-plugins) makes that check the last of its four steps. Claude reads the rendered PNG back and inspects it before handing it over. It confirms four things: labels are legible, nothing overlaps, colors are distinguishable, and the story of the data is actually visible. When something falls short, the skill says to fix it and re-render until the chart is right.